The `skills` argument of `client.beta.agents.create`, in the Anthropic Python SDK, can mix skill types for one Claude Managed Agents (beta) agent. Below, the first entry attaches the pre-built Excel skill `xlsx`, and the second attaches a custom, workspace-authored skill by its `skill_*` ID at `latest`. The agent runs on `claude-opus-5-6`.

```python
import anthropic

client = anthropic.Anthropic()

agent = client.beta.agents.create(
    name="Financial Analyst",
    model="claude-opus-5-6",
    system="You are a financial analysis agent.",
    skills=[
        {"type": "anthropic", "skill_id": "xlsx"},
        {
            "type": "custom",
            "skill_id": "skill_01AbCdEfGhIjKlMnOpQrStUv",
            "version": "latest",
        },
    ],
)
```